# Runbook: closing out a Safety Case before its deadline

**Applies to:** the Safety Cases API (beta, part of the Compliance API) with the Python SDK. A Safety Case is a case from Anthropic that lists flagged messages and asks your team to investigate and report what it found.

**1. Compute the deadline.** Take the Safety Case's `created_at` and add 7 calendar days. Your single response request has to go out within that window.

**2. Get agreement on the finding before sending.** A response closes the Safety Case, and you can't change it afterward. Also check that no colleague has already answered with a file, since Anthropic counts whichever response comes first, by API or by file.

**3. Send the response.** Build the client with the admin key held in `ANTHROPIC_ADMIN_KEY`, then pass the case ID and the finding:

```python
import os

import anthropic

client = anthropic.Anthropic(api_key=os.environ["ANTHROPIC_ADMIN_KEY"])

case = client.beta.compliance.review.cases.respond(
    "rvc_01Hq3Zt8KpWv5NcR2yLbXs7D",
    determination="violation",
    policy_categories=["cyber"],
)

print(case.status.type)
```

**4. Confirm receipt.** On a 200, the body is the closed Safety Case, and its `status.reason.type` reads `responded`. That value tells you Anthropic has your response.

**5. If the outcome is unclear, resend the identical request.** A dropped connection may leave you unsure whether step 3 went through. Repeating the same response gives a 200 and alters nothing, which makes the retry safe.

**6. If you get a 400 with `case_closed`, stop.** When `error.details.error_code` is `case_closed`, the Safety Case was already closed and what you sent was a valid response other than a repeat of the first one. Editing the request and sending it again won't replace the response that counted.